An investment advisor who custodies with Schwab and wants Schwab Advisor Center® information available in Claude can use a connector listed in the Claude marketplace for that purpose. The connector carries the name Schwab Advisor Services. Its listing limits it to professional use and addresses it to advisors who custody with Schwab Advisor Services, so that they can bring Advisor Center information into their work with Claude.